**How to test a context lever on your own agent, following Anthropic's Claude Sonnet 5 method**

These steps mirror a measurement that Anthropic ran on August 19, 2026, using Claude Sonnet 5 on a 20-issue triage agent job and a long variant of it.

1. **Build the baseline first.** Turn on prompt caching and input trimming, meaning image resizing and tool search. With caching already on, trimming moved the 20-issue job from $0.57 to $0.42 USD a run (26% off) and the long variant from $1.38 to $1.09 USD (21% off).

2. **Add one lever per setting.** Anthropic compared the baseline with the same setup plus context editing, compaction, or a prune that rewrites oversized search results.

3. **Set thresholds for each job.** Anthropic used different values for the two jobs:

| Setting | 20-issue job | Long job |
| --- | --- | --- |
| Context editing starts once the prompt passes | 20,000 tokens | 50,000 tokens |
| Minimum tokens cleared | 2,000 | 40,000 |
| Recent tool uses kept | 3 | 3 |
| Compaction trigger | 50,000 input tokens | 80,000 input tokens |

4. **Repeat and average.** Each cost was the mean of three runs, taken from the usage fields in the responses. The requests carried no thinking setting, so thinking ran at the model's default.

5. **Choose a cutoff for noise.** Anthropic treated a change under 10% as no change.

6. **Record cache reads as well as cost.** In the long runs, 95% of prompt tokens came from the cache with no lever. That share was 85% with the prune and 85% with context editing. The prune's figure was broken out further: 89% on the first request after a task boundary and 81% on the other requests.